**Keeping dotfiles out of Glob results**

When Claude looks for files with Claude Code's Glob tool, files with a leading dot in their names are part of the results unless you say otherwise. To leave them out, give the environment variable `CLAUDE_CODE_GLOB_HIDDEN` the value `false`. Don't expect this to hide dotfiles elsewhere, since it has no effect on Grep, Read, `ls` or `@` file autocomplete. In a `settings.json` file:

```json
{
  "env": {
    "CLAUDE_CODE_GLOB_HIDDEN": "false"
  }
}
```